High-risk sessions are what set off the automated responses of risk detection in self-hosted Claude Managed Agents. A session is high risk when the agent did something risky, found a way to do it, or attempted to. When a daily check finds new ones, risk detection sends an email, which requires a connected mail server. If automatic pause is on and a check finds three or more in 24 hours, the server pauses the agent.